**Q: My understanding is that every Claude skill should get the same full, rigorous testing no matter who uses it. Correct?**

No. Anthropic's Complete Guide to Building Skills for Claude tells you to pick a testing approach that fits two things: the quality requirements of the skill and how visible it is. Its own contrast is between a skill that a small team uses internally and one deployed to thousands of enterprise users, which have different testing needs. The guide offers a range to choose from: manual testing in Claude.ai, scripted testing in Claude Code, and programmatic testing via the skills API. You match the level of rigor to the skill's audience and the quality it has to reach.